`taskBudget(...)` is a method on the `BetaOutputConfig` builder in the Anthropic Java SDK. It accepts the `BetaTokenTaskBudget` that describes a task budget for a Claude API request. The output config holding the budget is then handed to `.outputConfig(...)` on the request. Task budgets are a beta feature, so this request is sent through `client.beta().messages()`.

```java
.outputConfig(BetaOutputConfig.builder().taskBudget(BetaTokenTaskBudget.builder()...))
```

The `...` stands for the rest of the builder calls.